A furniture-assembly support agent runs in several regions, each reaching Claude through a different cloud. Its developer wants shorter uploads in long chats and goes hunting, platform by platform, for a separate conversation-storage service to call.

The search ends at the Messages API. Message threads, the beta feature that keeps a conversation on the server for a short time, list it as their only supported API on all four platforms: the Claude API, Claude Platform on AWS, Claude Models on Google Cloud (Anthropic managed) and Microsoft Foundry. A thread is created and continued by adding `thread` and the beta header `message-threads-2026-08-12` to a Messages API request:

```json
"thread": {"type": "continue", "previous_message_id": "<previous id>"}
```

No API exists to list, read or delete a thread. Message Batches and token counting don't support `thread`, and session threads in Claude Managed Agents are a different feature.